An engineer at a hosting provider rotates off the on-call team but still uses Claude for everyday work. The scheduling tool's developer needs to take her off that one team in Claude Enterprise while leaving her in the company's organization.

The Admin API has a request for exactly this scope of change: `DELETE /v1/organizations/rbac_groups/{rbac_group_id}/members/{user_id}`. It removes the member from the group, and the person remains a member of their organization. The call needs an Enterprise Admin API key with the `write:rbac_groups` scope. Both IDs go in the path, and the response echoes them:

```json
{
  "rbac_group_id": "rbac_group_01UvWxYzAbCdEfGhIjKlMn",
  "user_id": "user_01AbCdEfGhIjKlMnOpQrSt",
  "type": "rbac_group_member_deleted"
}
```

The scheduling tool can record `rbac_group_id`, `user_id` and the `rbac_group_member_deleted` type as its confirmation that the rotation was applied.